`claude-opus-5-5` is the model `id` shown in the example response of the Claude API's beta Get a Model endpoint, `GET /v1/models/{model_id}`. That example gives the model a `display_name` of "Claude Opus 5.5", a `line` of `opus` and a `lifecycle` of `active`. Those four fields, excerpted from the full response, read:

```json
"id": "claude-opus-5-5",
"display_name": "Claude Opus 5.5",
"lifecycle": "active",
"line": "opus"
```